**Requirements for moving a managed MCP server into a marketplace plugin**

Moving a Claude Desktop managed MCP server into a marketplace plugin, so that it runs on the host in SSH remote sessions, has three requirements:

- The host has SFTP, which Claude Desktop needs to copy the plugin.
- The server's command works on both the host and the user's device, where local Code sessions start it.
- `isLocalDevMcpEnabled` is `true` and `allowedPluginMcpServers` is unset. Otherwise, the session can refuse a plugin's local servers.